`<component-name>` is the last segment of the path `~/.claude/data/healthcare/<component-name>/`, where Anthropic's Claude for Healthcare plugin keeps local data. According to the plugin's conventions, it stands for the name of the MCP server and not for the name of the skill. The contracts skill shows the difference: its server writes to `documents/`, so with the default parent directory the data lands here:

```
~/.claude/data/healthcare/documents/
```